**"Kept" is not a permanent status**

The "kept" status, in a measured latency search that weighs many changes to a Claude API workload on an eval, marks a change that did its job when it was measured. The change still has to earn its place in the final result. Late in the search each kept change is removed once from the result. If that removal moves nothing measurable on what the change targets, the change is taken out for good, on the principle that fewer changes is better.